A developer on a MacBook can reach his sandbox gateway from the terminal, but the sandboxes themselves never manage to connect to it.

The openshell-policy project in Anthropic's claude-quickstarts repository traced this on NVIDIA OpenShell 0.1.2, using the docker driver on Docker Desktop for macOS with the gateway published on a host port as in `deploy/docker/`. Each sandbox's supervisor container used host networking and dialed the gateway at `127.0.0.1:<port>`. On Docker Desktop that address is the loopback of the Linux VM, not of the Mac. A gateway reachable from the Mac was therefore unreachable from the supervisors unless it also ran on the VM's host network, and once it did, the Mac could not reach it. None of this was documented, and the project's ISSUES.md lists it as a setup trap on macOS that the docker deployment docs should cover.